Mateo's property-listings browser sends back every home in a city in one response. For big cities the panel doesn't render in Claude Desktop, so he has been telling testers to search only small towns.

The browser is an MCP App, an interface fed by an MCP tool's result. In claude.ai and Claude Desktop, a result above approximately 150,000 characters goes to the sandbox filesystem when Claude's code execution sandbox is active, and the app receives only a pointer to the file. Two changes keep the initial result under that threshold.

Mateo can paginate: return a summary or the first page of listings, and let the user request more through follow-up interactions. He can also fetch details on demand, using app-initiated tool calls, which the widget itself makes, to load additional data as the user explores instead of returning everything upfront.